**Design note: file editing inside our Claude-powered application**

**Goal.** We want users to ask for file changes in plain language from within our own application, which is built on the Claude API.

**Choice.** We will use Claude's text editor tool, a tool whose schema is built into Claude and through which Claude requests operations on files and directories. It is valuable in three situations: applications that edit files programmatically, environments that lack a full-featured code editor, and Claude-powered applications that integrate file editing directly. Our project matches the first and the third.

**What we gain.** The tool lets us replicate much of the functionality of an AI-powered code editor inside our own product. It also gives us fine-grained control over how Claude interacts with the file system.

**Reference scenarios.** Two examples from the Claude Academy course "Building with the Claude API" describe the behavior that our design has to support. That course provides tool versions both for models named with the "claude-3" prefix and for other models.

- *Single operation.* Given the prompt "Open the ./main.py file and summarize its contents", Claude views the file with the tool, reads what is in it, and returns a summary.
- *Chained operations.* Asked to write a function in `./main.py` that calculates pi to the 5th digit and to create `./test.py` to test it, Claude views `main.py`, replaces its contents with the new implementation, and then creates `test.py` containing unit tests.

**Consequence for the design.** The second scenario shows that one user request can produce several tool operations in sequence. Our application has to handle a view, a replacement and a file creation that all come from the same prompt.